**We use neither CloudFormation nor Terraform. How do we know what to build for Enterprise Frontier Safeguards storage on S3?**

Use the CloudFormation template as your specification, even though you won't deploy it. For customer-owned storage in Enterprise Frontier Safeguards (beta), the process is:

1. In the Claude Console, open the **Connect storage** dialog's **Create in AWS** step.
2. Select **CloudFormation** to download the template.
3. Switch to **Your own tooling** and write down the external ID and the role ARNs.
4. Reproduce every setting in the template with your tools.

Wherever the template has a `${…}` placeholder, substitute your own value, and use `aws` for the partition. Copy faithfully, because the dialog's **Test setup** compares parts of what you built with that template.